After a long lunch, Oyelaran, a climate researcher, returns to a chat in which she had loaded a large dataset that morning and finds that it has to be loaded again. Earlier, moving from one step to the next had been seamless.

This is how Claude Science in Claude handles what the closed Claude Science desktop app called persistent kernels. Your data stays loaded between steps, which explains the smooth morning. When code runs in the cloud, which is the default, that data may be cleared when a chat is idle, and that fits what happened over lunch. To keep the data loaded longer, Oyelaran should have Claude Science run code on her own computer or cluster instead of in the cloud.